**Cached prefix and Batch API for high-volume moderation**

To moderate content at volume with Claude-extracted fields, keep the schema in a cached prefix of the prompt and use the Batch API whenever you run a backfill. Both measures target the one model call that every piece of content requires, the call that turns a submission into typed fields for a deterministic rule engine. This advice applies to the extraction step of "Content policy enforcement with Claude", the Claude Cookbook guide that compiles written policy into JSON rules.